**Q: I came across "Astronomer Data Agents" while looking at Claude add-ons. What is it, exactly?**

Astronomer Data Agents is a plugin in the Claude plugin marketplace, found at claude.com/marketplace/plugins/astronomer-data-agents. Its listing calls it "a comprehensive data engineering toolkit for Apache Airflow and Astronomer." The listing's short summary names the jobs it covers: authoring DAGs (the pipeline definitions that Airflow runs), debugging failures, tracing lineage, profiling tables, migrating from Airflow 2 to Airflow 3, and managing deployments. The plugin bundles skills for Claude, an Airflow MCP server, and a command-line tool named `af`.